A museum's audio-guide backend generates exhibit descriptions with Claude. The developer has just subscribed to Claude Platform on AWS and plans to reuse the API key and the staging and production workspaces from the museum's direct Anthropic account.

That plan fails because nothing of that kind transfers. API keys, workspaces, and Claude Console settings belong to the first-party Anthropic organization and don't carry over to the new Claude Platform on AWS organization, which is separate.

Two pieces of work replace the copy:

- Create the staging and production workspaces in the new organization, and recreate any Claude Console settings the team relies on.
- Switch the audio-guide service to Claude Platform on AWS authentication, meaning AWS credentials or an API key generated in the AWS Console.

The old key remains tied to the old organization, which can keep serving traffic while the switch happens.